**Why am I seeing an empty `thinking` block right before Claude's `wait` call, where I expected a summary of the finished job?**

Text from Claude doesn't always arrive in a `text` block. On some Claude models, whatever Claude writes ahead of a tool call can be returned as a `thinking` block, and `wait` counts as a tool call. On those models, the default `thinking.display` setting leaves that block empty.

Async tools on the Claude API run into this easily. Claude can report the outcome of one call and then use `wait` for another call that is still running. The report is then text before a tool call, so it can come back as the empty block that you saw. If your application must show such reports, give Claude a tool that sends the user a message.